# Porting a `limited` networking block from Python to Java, PHP, C# or Go

A cloud environment in Claude Managed Agents (beta) defines the sandbox where an agent runs, and `limited` networking restricts which hosts that sandbox can reach. Here is a Python definition to carry over to another SDK:

```python
environment = client.beta.environments.create(
    name="api-access",
    config={
        "type": "cloud",
        "networking": {
            "type": "limited",
            "allowed_hosts": ["example.com", "*.example.com"],
            "allow_mcp_servers": True,
        },
    },
)
```

Field names differ between SDKs, and the capitalization of "MCP" is the easiest detail to get wrong.

| Python | Java | PHP | C# | Go |
| --- | --- | --- | --- | --- |
| `allowed_hosts` | `allowedHosts` | `allowedHosts` | `AllowedHosts` | `AllowedHosts` |
| `allow_mcp_servers` | `allowMcpServers` | `allowMCPServers` | `AllowMcpServers` | `AllowMCPServers` |

The values stay the same in every language. A host entry is a hostname or a wildcard pattern with no URL scheme, port or path. Keep both entries above when you port them, because they cover different hosts: `example.com` matches that one name and would miss `www.example.com`, while `*.example.com` matches all subdomains and skips `example.com` itself.

Dropping a boolean during the port changes behavior, since `allow_mcp_servers` and `allow_package_managers` both default to `false`:

- With the MCP flag off, creating a session returns a 400 error if the agent, or an agent it can delegate to, declares an MCP server on a host missing from the list. Either turn the flag on, which opens the MCP server endpoints configured on the agent, or list each server's host.
- With the package manager flag off, an environment that specifies `packages` is rejected with a 400 error. Listing the registry hosts yourself does not satisfy this check.